**Reference card: personal preferences in Claude Code**

This card lists settings that an individual developer is likely to adjust. "Any file" means the key can go in user settings (`~/.claude/settings.json`), project settings (`.claude/settings.json`), local settings (`.claude/settings.local.json`) or managed settings deployed by an organization.

| You want to | Key | Where it goes |
| :- | :- | :- |
| Type in the input prompt with vim key bindings | `editorMode` | Any file |
| Stop `:shortcode:` emoji suggestions and replacement | `emojiCompletionEnabled` | Any file |
| See Claude's last response as comments when editing with Ctrl+G | `externalEditorContext` | `~/.claude.json` |
| Feed `@` file autocomplete from your own command | `fileSuggestion` | Any file |
| Change how often the session quality survey shows up | `feedbackSurveyRate` | Any file |
| Switch the file snapshots behind `/rewind` off or on | `fileCheckpointingEnabled` | Any file |
| Turn dynamic workflows on or off for yourself | `enableWorkflows` | Any file |

One row differs from the rest. `externalEditorContext` is a global config key, so Claude Code keeps it in `~/.claude.json` instead of in a settings.json file.

The workflow row has a look-alike. `enableWorkflows` changes dynamic workflows relative to your plan's default and is the key for a personal choice. `disableWorkflows`, also allowed in any file, turns dynamic workflows off for everyone.

Before disabling snapshots with `fileCheckpointingEnabled`, remember that those snapshots are what `/rewind` restores.